Amara wants a Claude Code cloud session to run the Xcode build on her Mac, but she hasn't yet given cloud sessions permission to use the computer. That permission lives in Claude Desktop, the app through which the session reaches her machine.

She opens **Settings > Code** (or **Settings > Claude Code**), scrolls to the **Remote Control** group, and makes three changes:

1. She sets the **Use Remote Control from your phone and other devices** dropdown to **Continue and start new sessions** or **Only start new sessions**.
2. Under **Cloud sessions on this computer**, she turns on **Let cloud sessions use this computer** and selects **Allow**.
3. Her Xcode project isn't in the **Folders** list, so she selects **Add folder**.

On Windows, where support is rolling out gradually, a line under **Folders** explains the reason if Claude can't use the computer.